A construction firm wants to run three years of old bids through Claude to train its estimators, and the developer intends to start the job today and "get the negotiated price applied afterward." On Claude Platform on AWS, the Anthropic-operated Claude API billed through AWS Marketplace, that adjustment isn't available. A private offer's discount begins when the offer is accepted, and usage incurred earlier can't be discounted retroactively. Holding the big job until acceptance keeps it under the discount.

Order matters in two further ways. If the firm is moving from an existing Anthropic organization and the move involves a private offer, it should complete sign-up before the offer is accepted. If it already holds an Amazon Bedrock private offer, it should contact its Anthropic or AWS account representative before signing up, so that the discount applies from the first request.